**Must I reconnect my S3 bucket from scratch every time I fix something the test flagged?**

Not for a retest. After you fix a problem with customer-owned storage for Enterprise Frontier Safeguards (beta), the way to rerun the checks in the Claude Console depends on whether the setup dialog is still on screen:

* **Dialog open:** click **Test again**.
* **Dialog closed:** go to **Storage destinations**, click **Finish setup**, and then click **Test setup**.

**Finish setup** keeps the AWS account and bucket name you entered, so a fix that needs a new bucket name starts from **Connect storage** instead. If the test still fails after your fix, tell your Anthropic account team.